**Q: So Claude Haiku 5.5 gets shut off on October 7, 2027? Trying to confirm before I sign a roadmap.**

That date is the earliest possible retirement, not a scheduled shutdown. Anthropic commits that each model will retire "not sooner than" a given day:

- Claude Haiku 5.5: October 7, 2027
- Claude Fable 5.2: November 9, 2027
- Claude Opus 5.6 and Claude Sonnet 5.6: December 21, 2027

The commitment covers the platforms that Anthropic operates. Partner-operated platforms set their own dates, so if you call Claude Haiku 5.5 through one of them, confirm the timeline with that platform before you put it in the roadmap.